The `is-this-a-problem` skill (product-legal plugin, anthropics/claude-for-legal) has two trap entries about training models on data. "Can we train on this data?" is flagged because usage rights for the original collection purpose may not extend to training; the catch is "What did we tell users when we collected it? What jurisdictions are the users in?" "We're just fine-tuning on our data" is flagged because training data rights, output IP and vendor obligations all change, and the skill routes it to `/ai-governance-legal:vendor-ai-review`.